**Server-side classifier review blocked by a gateway**

Server-side classifier review, where the server checks Claude Code's auto mode actions within the session's model requests, can be blocked by an LLM gateway or proxy. The fix belongs to whoever runs the gateway: ask them to pass the review request and results through. Until that's done, switch to Manual mode if auto mode denies actions. Sessions that can't prompt you, such as `-p` runs, need one more step, which is adding allow rules for the actions you want Claude to take.